The director of a small community literacy charity has four staff, a tight budget and more requests than she can meet. She wonders whether any AI product was made with organizations like hers in mind.

Claude for Nonprofits is Anthropic's offering for nonprofit organizations. Anthropic describes three uses for it: funding a mission, changing how an organization runs, and building new tools or services for the communities that a nonprofit serves. The company says it was "designed in collaboration with nonprofits, so you can accelerate the work that matters most on day one." Anthropic's stated aim is to help nonprofits turn limited resources into lasting impact. It says small teams can use Claude to bring expertise in-house and take on problems they used to pass up or pass along, which is close to the director's situation.